**Q: I copied `message.content` from a Python example into my TypeScript Claude Agent SDK app and can't get at the assistant's blocks. What's wrong?**

The path has one more level in TypeScript. In the TypeScript Claude Agent SDK, both `AssistantMessage` and `UserMessage` wrap the raw API message inside a `.message` field. The content blocks are therefore at `message.message.content`, not at `message.content`.

```typescript
import { query } from "@anthropic-ai/claude-agent-sdk";

for await (const message of query({ prompt: "Summarize this project" })) {
  if (message.type === "assistant") {
    for (const block of message.message.content) {
      if (block.type === "text") {
        console.log(block.text);
      }
    }
  }
}
```

Your Python example was correct for its language, where an `AssistantMessage` exposes blocks directly through `message.content`. The final text on a successful result message is read from `message.result` in both SDKs.